**If I connect to Chrome through a DevTools URL, do my approval callback and URL allowlist stop working?**

They keep working. A browser reached at a DevTools URL is one example of what the Claude SDK browser toolset (beta, Python and TypeScript) treats as remote: a browser that doesn't share a filesystem with the process running the SDK. A browser in another container and one from a hosted browser service are remote in the same sense.

For all of these, three checks still run in your own process: the URL policy (the check on `navigate` calls), request interception, and `confirm` (the callable that approves or refuses a call). File handling is the part that differs, because a remote browser reads and writes its own filesystem.